Members and groups are the two things a program handles when it manages users in a Claude Enterprise organization. A group links members to custom roles. An administrator can start setting up the organization in Organization settings in claude.ai, but for doing this member and group work in code, the route is the Admin API. The program gets an admin credential first; an Enterprise Admin API key works through the APIs its scopes cover.